A backend engineer has a fresh token and has added every permission the reference lists, yet one particular Zoom call keeps failing while others succeed. He is ready to regenerate credentials for the third time.

The Zoom plugin's Token and Scope Troubleshooting guide, from a partner-built Claude plugin in Anthropic's knowledge-work-plugins repository, raises another possibility. It warns that some Zoom endpoints are not usable with some token types, and one of its common fix patterns is to validate that the endpoint actually supports the app's type.

To check, he confirms his app type (Server-to-Server OAuth, General App with User OAuth, Chatbot, Meeting SDK or Video SDK) and the token he sends. He then uses the zoom-rest-api skill, whose purpose in the guide is to tie the failing endpoint to its required scopes and app type.